An engineer testing a back-office assistant for a luggage seller asks why it should look up a product a second time when that product has just appeared in search results. The catalog-listings skill of the merchant agent, in Anthropic's anthropics/commerce-agents repository, gives the reason. It tells Claude to fetch the record with `get_listing` before proposing any edit.

A search row, the entry a search returns for a listing, is not what an edit can be built on. According to the skill, the attributes, description and review snippets that an edit rests on are in the full record and not in that row. So when a staff member asks for a better suitcase description, the order the skill sets is `get_listing` first and the proposed text second.